**Q: My new laptop's disk was nearly full when I imported, and now several chats have no attachments. Can I get them back?**

Yes. Claude Desktop 5.11492.0 and later don't copy an attached file if free disk space would fall below 512 MB during the import. The unzipped export also takes up space on the same disk until the import ends.

In Claude Desktop on third-party (3P), free up disk space, import the same file again, and click **Import as my own**. The import adds a second copy of each affected session, this time with its attached files, and the first copy stays. Keep both imports under **Import history** afterward, because removing either one deletes sessions.